**The scaffold-component example skill**

`.claude/skills/scaffold-component/SKILL.md` is an example skill in Delba de Oliveira's July 22, 2026 article on Claude Code verification loops. Given a PascalCase component name, it has Claude create three files under `src/components/<Name>/`: `<Name>.tsx`, a function component with a typed props interface and a default export; `<Name>.test.tsx`, a React Testing Library test asserting that the component mounts without throwing; and `index.ts`, which re-exports the default and any named exports. Its frontmatter is:

```
---
name: scaffold-component
description: Scaffold a new React component under src/components/, including the component file, its co-located test, and an index export. Use when the user asks to create a new component.
allowed-tools: [Read, Write, Edit, Bash, Glob]
---
```